A Go or C# developer choosing where a mounted file goes in a Claude Managed Agents (beta) session writes the parameter with two capitals and no underscore: `MountPath`. Someone working in Java or PHP starts it in lowercase instead: `mountPath`. All of these set the same thing, the file's location under the session's uploads directory, and they correspond to the parameter called `mount_path` in Python.